An architecture firm's C# project assistant should remember decisions about each building, and the firm wants those notes in the cloud storage it already uses for drawings. The developer would rather write storage code than request plumbing.

The memory tool on the Claude API suits this because the application controls where the files live. Four SDKs supply a helper that manages the tool interface and the tool-use loop, the cycle of running Claude's requested operation and sending back the result. The developer fills in the storage part:

- **C# and Python:** subclass `BetaAbstractMemoryTool`.
- **TypeScript:** use `betaMemoryTool`.
- **Java:** implement `BetaMemoryToolHandler`.

For the firm, that means a `BetaAbstractMemoryTool` subclass that talks to its cloud storage. A database, files on disk or encrypted files are equally valid backends. The helpers belong to the SDK's beta namespace, although the tool needs no beta header, and paths outside `/memories` must be rejected.